A tutoring platform shows a sidebar of everything attached to a student's agent session. The loop that prints each attachment's ID works for worksheets, but the developer assumed every row would have an ID, and sessions that include a memory store break that assumption.

In Claude Managed Agents, a beta API, the things attached to a session are called resources. The Ruby SDK lists them with `client.beta.sessions.resources.list(session.id)`, and the entries are in `.data`. A memory store entry has no `id`, so code that reads `entry.id` should skip entries whose type is `:memory_store`:

```ruby
listed = client.beta.sessions.resources.list(session.id)
listed.data.each { |entry| puts "#{entry.id} #{entry.type}" unless entry.type == :memory_store }
```

The check compares `entry.type` with the Symbol `:memory_store`. Because the `unless` condition is evaluated first, `entry.id` is read only for the other kinds of resource, such as attached files.